**I assumed the official plugin marketplace ships preconfigured with Claude Code. I've been working in the VS Code extension for a while and it isn't there. Is my install broken?**

A missing marketplace is expected in that situation. The `claude-plugins-official` marketplace is normally registered automatically the first time you start an interactive terminal session of Claude Code. If you have only used the VS Code extension, that step hasn't run.

Claude Code also skips or postpones the registration in three cases: a policy blocks the source, `CLAUDE_CODE_DISABLE_OFFICIAL_MARKETPLACE_AUTOINSTALL` is set, or an earlier attempt failed and is waiting to retry. The command for adding the marketplace manually in a session is `/plugin marketplace add anthropics/claude-plugins-official`.